**Dividing Authentication Between Backend and Client: Zoom Meeting SDK on Electron**

The Zoom plugin is a partner-built Claude plugin in Anthropic's `knowledge-work-plugins` GitHub repository, made for planning, building and debugging Zoom integrations. Among its Meeting SDK materials is an example called Authentication Pattern, written for apps built on Electron, the desktop application framework. The pattern assigns authentication to two parties. A backend produces the Meeting SDK JWT (a JSON Web Token, which is a signed token), and the Electron app presents that token to authenticate with the SDK.

The backend has three duties. It accepts meeting context inputs, it generates a Meeting SDK JWT that is short-lived, and it returns the token to the client. The recipient is specified as an authenticated Electron client session, so the session is already authenticated when the token is handed over.

One guardrail marks what stays out of the client: "Do not persist SDK secret or signing logic in Electron bundle." The rule covers two things, the SDK secret itself and the logic that signs the JWT. Generation of the token belongs to the backend, and the Electron app receives a finished token from it.

The token's short lifetime is paired with another guardrail, worded as "Refresh token on expiry windows." An integration that follows the pattern therefore treats the Meeting SDK JWT as something that expires and gets renewed, and it plans for that refresh from the start.